Kwame runs a language-tutoring chat where lessons last dozens of turns. His code keeps an array of everything said so far and uploads all of it again with each new sentence from the student.

A message thread, a beta feature of the Anthropic TypeScript SDK, keeps the conversation on the server. Each request then carries only the new messages instead of the whole history. Kwame creates one with `client.beta.messages.thread(...)`, which takes the same params as `create()`:

```ts
const thread = client.beta.messages.thread({
  model: 'claude-sonnet-5-6',
  max_tokens: 1024,
  system: 'You are a patient Spanish tutor.',
});
```

Creating the thread sends nothing, so he can set it up when the lesson screen opens. The first request goes out with the first turn, when he calls `thread.send()` with the student's message.